`anthropic.com/role=server` is the selector in the Kubernetes command that reads the server log of a self-hosted Claude Managed Agents deployment:

```
kubectl -n cma-server logs -l anthropic.com/role=server --tail=-1 --prefix
```

The Docker Compose equivalent names the `migrate` and `cma-server` services:

```
docker compose logs migrate cma-server
```

Either command gives you the text to search when risk detection doesn't work. Do that search before restarting the server, since many of the console's risk detection messages have their explanation only in the log.